Colleagues who need the same files and context to stay in place while they work with Claude use a shared workspace called a project. Whether the member who built that workspace may open it to others in a Claude Enterprise organization, and how broad the audience may be, is controlled by projects sharing. That setting is one of the organization's governance choices for customizations.